A Slack link holds both values needed to find a thread's Claude Tag sessions through the Compliance API, which an Enterprise plan organization must have enabled. Take this link to the start of a thread:

```
https://example.slack.com/archives/C0456EFGH/p1700000000000100
```

The segment `C0456EFGH` is the `channel_id`. The digits following `p`, with a period inserted ahead of the final six, give `1700000000.000100`, the `thread_id`. When the link points to a reply instead, read its `thread_ts` parameter, which carries the `thread_id`. Both values are matched against each session's `slack` field.